**Frequently asked questions about compaction in the Claude API**

*My chat application resends the whole history on every call. What helps when that history gets very large?*
Compaction is the beta feature built for long conversations. Once a request's input tokens reach a threshold called the compaction trigger, the API summarizes the earlier context on the server. The application writes no summarizing code of its own.

*At what size does it start?*
The default trigger is 150K input tokens, and compaction runs automatically when the input reaches it.

*Which models can use it?*
Support covers Fable and Mythos 5, 5.1 and 5.2, Opus 4.6 and later, and Sonnet 4.6 and later.

*What does the request look like in Python?*
It goes through `client.beta.messages.create()` with two additions, a beta flag and a `context_management` edit:

```python
import anthropic

client = anthropic.Anthropic()
messages = [{"role": "user", "content": "Let's plan the database schema for a library"}]

response = client.beta.messages.create(
    betas=["compact-2026-01-12"],
    model="claude-opus-5-6",
    max_tokens=16000,
    messages=messages,
    context_management={"edits": [{"type": "compact_20260112"}]},
)
messages.append({"role": "assistant", "content": response.content})
```

*Why are there two similar-looking strings?*
They do separate jobs. The hyphenated `compact-2026-01-12` is the beta flag and belongs in `betas`. The edit type `compact_20260112`, written with an underscore, belongs inside `context_management`.

*Can I keep saving only the reply text in my history?*
No. When compaction runs, the response carries a `compaction` block, and later requests have to send that block back. The last line of the example stores `response.content` whole for this reason. Extracting the text for display is fine, provided that the history keeps every block.